Whenever a request fails, the eval script for a Claude-based fitness-class scheduler immediately tries again in a tight loop and logs nothing about it. Its author likes how clean the output looks.

Before round 1 of the `/claude-api hillclimb` workflow, which tunes a Claude app against a fixed eval, that behavior has to be checked. Request retries should back off with jitter, meaning longer and slightly randomized waits between attempts, and they should be counted rather than silently absorbed. Her loop fails on both points.

`runner-scaffold.mjs` asserts this retry behavior by default, along with a second check that the `model` value is read from the response instead of from config. A user-supplied runner like hers must be inspected for both. She adds backoff with jitter, records the retry count, and runs one smoke case to read the served `model`.